**If I leave `$schema` out of a schema in my MCP server, which JSON Schema version will clients assume?**

They will assume JSON Schema 2020-12. The Model Context Protocol (MCP) specification 2026-07-28 makes 2020-12 the default dialect, and both clients and servers MUST support it for any schema that has no explicit `$schema` field. This schema is therefore read as 2020-12:

```json
{
  "type": "object",
  "properties": {
    "name": { "type": "string" },
    "age": { "type": "integer", "minimum": 0 }
  },
  "required": ["name"]
}
```

A schema MAY name another dialect through `$schema`, but 2020-12 is the only dialect that every implementation has to support. Clients and servers SHOULD also document which schema dialects they support, so check the other side's stated list before you depend on something like draft-07.